**Q: I keep a plugin in a subfolder of my repo and pass it with `--plugin-dir`. The skills in its `.claude/skills` folder used to show up when I launched Claude Code from the repo root. They're gone now. What happened?**

Nested skill loading changed in Claude Code 2.1.325, released November 13, 2026. From that version, `.claude/skills` folders inside `--plugin-dir` plugins stopped loading in a session started above them, and your repo root is above the plugin's folder. To get those skills back, start Claude Code in the plugin folder itself instead of in a parent directory.